The system prompt for a gardening app's plant-care agent includes a plea: only consult these three university extension sites. The developer would prefer a setting over a request, and also wants fetched pages kept to a manageable size and searches tied to the grower's area.

Claude Managed Agents added such settings on August 19, 2026. To restrict which sites an agent's `web_search` and `web_fetch` tools can reach, set `allowed_domains` or `blocked_domains` on that tool's entry in the `configs` array of `agent_toolset_20260401`.

For this app, `allowed_domains` with the three sites fits, and it goes on both the `web_search` entry and the `web_fetch` entry, since each tool has its own. Two more options were specific to one tool: the `web_fetch` entry also accepted `max_content_tokens`, and the `web_search` entry accepted `user_location`.